**Q: How are Zoom Meeting cloud recordings controlled? I assumed it goes through the Meeting product's settings and Zoom's REST APIs. Is that right?**

Yes. The Zoom plugin for Claude, found at `partner-built/zoom-plugin` in Anthropic's knowledge-work-plugins GitHub repository, has a Video SDK Linux note titled "Cloud Recording (Video SDK vs Meetings)". It names those same two routes: "Meeting cloud recordings are managed via Meeting product settings and REST APIs."

That statement is about the Zoom Meeting product. The note treats Video SDK sessions as a separate case with a different lifecycle, and it lists the difference between the two as something to clarify with customers.